**Reading an August dollar figure months later**

A developer planning a tenant-inquiry assistant for a property manager copies per-task costs out of Anthropic's cost-and-intelligence guide and heads the column "current cost, independently verified".

Both halves of the heading need correcting. Unless noted otherwise, the guide's dollar figures are USD at the list prices in effect when each benchmark ran, so a run from August 2026 reflects the prices of that time. The measurements are also Anthropic-internal runs of the benchmarks, except where a reference says otherwise.

Check the numbered reference behind each figure, because exceptions are written there or in the surrounding notes. One example is the Claude Sonnet 5.5 runs of September 24, 2026, which use the model's current cache-read price rather than its launch price. A safer heading is "Anthropic-run, list price at run date", with exceptions flagged per row.